**How to Set Up Kotlin LSP in Claude Code**

Kotlin LSP, found in the Claude plugin marketplace, adds a Kotlin language server to Claude Code for code intelligence, refactoring and analysis. A language server is a program that analyzes code and passes its findings to a development tool. The plugin depends on a separate command-line program, the Kotlin LSP CLI, which has to be installed for the plugin to work.

**Step 1: Confirm the project type.** The plugin is optimized for JVM-only Kotlin Gradle projects, that is, Kotlin projects built with Gradle that target only the Java Virtual Machine.

**Step 2: Confirm the Java version.** The Kotlin LSP CLI requires Java 17 or later.

**Step 3: Install the plugin.** Add Kotlin LSP to Claude Code from its marketplace listing.

**Step 4: Install the CLI.** Run this command:

```
brew install JetBrains/utils/kotlin-lsp
```

**Step 5: Work with Kotlin files.** With the CLI installed, the plugin activates automatically whenever Claude Code is working with Kotlin files, so there is no manual activation step.

**What to expect afterward.** According to its listing, the active plugin gives intelligent code suggestions, error diagnostics and refactoring capabilities as development proceeds.